The self-hosted Agent Proxy is a Claude Code component, in public beta, that you run on a Linux VM of its own or in a Kubernetes pod. It sits in front of your self-hosted runners, the machines or pods that run sessions for a self-hosted environment. After you point the runners at it, their sessions reach allowed hosts through the proxy, and the proxy also carries the runners' calls to the Anthropic API. Runners that register directly are an exception, as is a proxy rollback. Review the proxy's limits before setting it up.